Five voicemails left unreturned over six weeks is a supervision flag, according to an example of the kind of pattern that a contact record can bring into view in a law school clinic. The same record is meant to help at handoff, when a student taking over a case can learn the client's story by reading instead of interviewing the client again. Both claims appear in the `client-comms/` README of Anthropic's `legal-clinic` plugin (Claude for Law School Clinics), which describes the per-case `log.md` communication log.